**We're moving self-hosted Claude Managed Agents from GKE to another Kubernetes distribution. How much of my sandbox-stop script has to change?**

Only the first lookup. GKE gets the sandbox's name from `sandboxes`; other Kubernetes gets it from `sandboxclaims`, at a different JSON path:

```bash
# GKE
SANDBOX=$(kubectl -n cma get sandboxes \
  -l anthropic.com/session-id=sesn_local_011CZkZAtmR3yMPDzynEDxu7 \
  -o jsonpath='{.items[*].metadata.name}')

# Other Kubernetes
SANDBOX=$(kubectl -n cma get sandboxclaims \
  -l anthropic.com/session-id=sesn_local_011CZkZAtmR3yMPDzynEDxu7 \
  -o jsonpath='{.items[*].status.sandbox.name}')
```

The rest is identical on both. It reads the pod's name from the sandbox's `agents.x-k8s.io/pod-name` annotation, in case the two names differ, and deletes only the pod:

```bash
POD=$(kubectl -n cma get sandbox "${SANDBOX:?}" \
  -o jsonpath='{.metadata.annotations.agents\.x-k8s\.io/pod-name}')
kubectl -n cma delete pod "${POD:-${SANDBOX:?}}" --grace-period=1
```

Use your own session's ID, pause the session's agent before running any of it, and leave `--force` off.